**What's a "work item" in self-hosted Claude Managed Agents, and how do I force-stop one from Python?**

A work item is a session's entry in its environment's queue. Force-stopping it ends the worker's token for that session, and it's the step that follows stopping the sandbox by hand. You must do it as an administrator. In the Python SDK the call is under `client.beta`, and it takes the session ID and the environment ID:

```python
client = Anthropic()

work = client.beta.environments.work.stop(
    "sesn_local_011CZkZAtmR3yMPDzynEDxu7",
    environment_id="env_local_01595EKxaaTTGwwY3kyXdtbs",
    force=True,
)
print(work.state)
```

Check that the printed state is `stopped`. If the session has been deleted, the request gets a `404` error.